**Q: I thought the Archives report in TRES Finance could give me balances for any past date I type in. Is that how it works?**

No, that describes the other historical option. Asset Balances - Archives (`ARCHIVED_BALANCES`) pulls from actual commit snapshots, meaning the exact data that was collected at that time. If no commit exists for the target date, Archives has no data. Asset Balances with Time Capsule (`HISTORICAL_BALANCE`) reconstructs balances at any past date without needing a prior commit, so it still returns data in that case. The `tres-report-advisor` skill in the TRES Finance plugin for Claude Code calls Time Capsule best for most users and reserves Archives for when you need the data exactly as it was collected.